A live real-estate chat tool must keep answering even when a deploy changes its system prompt mid-conversation. It uses compaction (Claude API beta) on Claude Fable 5.1 and keeps recent turns with thinking. Such a change can invalidate that thinking under the prefix check, which compares returned blocks with their original conversation.

For production, the developer can set `prefix_mismatch_behavior` to `"drop_block"`, sending the beta headers `compact-2026-09-04` and `thinking-binding-controls-2026-08-01`:

```python
thinking={
    "type": "adaptive",
    "block_binding": {"prefix_mismatch_behavior": "drop_block"},
}
```

Requests then succeed when a kept-thinking condition is broken. The loss remains visible: every dropped block appears in the response's `input_transformations` with `reason: "prefix_binding_mismatch"`. If an entry's `path` points into a kept turn, a condition failed for that turn's thinking. The conditions are compaction on a preserved-thinking model, unchanged kept turns directly after the summarized messages, and stable `system` and `tools`.